**Timeline: one hour of Claude Code training at PwC**

PwC trained 400 leaders and consultants on Claude Code in a single session lasting about an hour. The sequence below follows the account of PwC partner Ussama Baggili in Anthropic's customer Q&A.

**Before the session.** Installing Claude Code can be complex when package installations are restricted. PwC reduced setup to a single-line script that installed everything, and it handled the security hurdles ahead of time so that people could put the tool to use immediately.

**At the start.** A coach plugin that PwC built for Claude Code greeted each trainee. Its job was to keep 400 people moving at pace through the hour. It laid out the structure of the training, coached trainees to begin with the outcome in mind and work backwards, and led them to their first prompt. The exercises simulated a day in the life of three tasks that PwC does often: responding to proposals, writing functional and technical specs, and building applications or mobile applications.

**Within 15 to 20 minutes.** Participants had initial draft responses to an RFP (request for proposal) ready for their review.

**Within another 15 to 20 minutes.** They had draft functional and technical specs for what they were going to build.

**By the end of the hour.** People were posting screenshots in the team chat of the mobile apps they had built with Claude Code. Baggili said that, regardless of whether the work was perfect, people left positive and optimistic about the tool.